**What a phone needs before Claude Code can alert it**

Getting alerts from a local Claude Code session onto a phone takes preparation on both ends. The phone needs the Claude app for iOS or Android, signed in to the account and organization that Claude Code uses in the terminal, with the operating system's notification permission granted. On the computer, feature-flag fetching must remain on, and `/config` is where you switch on **Push when actions required**, **Push when Claude decides**, or the pair. Together these steps enable mobile push notifications, which Claude can send while Remote Control is active.